**Add-on or connector? Two ways Claude edits Google files**

On October 6, 2026, Anthropic described two routes by which Claude can work on Google Docs, Sheets, and Slides files. One is the Claude for Google Workspace add-on. The other is a set of new Google Docs, Sheets, and Slides connectors. Both were in beta when announced, and they differ mainly in where the user begins.

| | Claude for Google Workspace add-on | Google Docs, Sheets, and Slides connectors |
|---|---|---|
| Starting point | The open Google file | Claude |
| Where Claude appears | A sidebar next to the doc, sheet, or deck | The Claude chat |
| What Claude does | Reads the open file, sees the selection, and makes changes directly in the file | Creates and edits the user's Google files from the chat |
| Status on October 6, 2026 | Public beta | Beta |

With the add-on, Claude comes to the file. A user who has a spreadsheet open gets Claude in a panel beside it, and Claude can tell which part the user has selected.

The connectors, in Anthropic's words, "work the other way around." The conversation with Claude comes first, and Claude creates or edits the Google file from there.

One condition attaches to the connectors: on Team and Enterprise plans, an Owner has to enable them before they can be used.